**Automating recurring data work in Slack**

Much data work recurs, such as pipeline health checks and KPI monitoring. Anthropic's data team has handed several such jobs to automation: a summary ahead of the weekly standup, monitoring of tests, observability for pipelines and dashboards, and triage of incoming questions. Each runs either on a schedule or when something unusual changes. The mechanism, described in the team's August 13, 2026 article, is a Claude Tag loop, and asking @Claude which repetitive jobs it has noticed in one's channels is a way to get help designing one.